Priya manages a warehouse and has two repeated requests for Claude. She wants the weekly shipping report laid out with late orders first and totals at the bottom. She also wants short, blunt answers in every conversation, whatever the topic. She isn't sure whether both belong in the same place.

They belong in different places in unified Claude, the experience that combines chat and Claude Cowork in a single conversation. The report layout covers one kind of task, so it fits a skill, which records how she wants a task done so that Claude follows those steps whenever the task comes up. The blunt tone should hold everywhere, so it goes in **Instructions for Claude**, under **Settings > Your Claude**.

The deciding question is scope: steps for one kind of task go in a skill, and preferences for all conversations go in **Instructions for Claude**.